**Context-management layers: which to adopt first**

The context-management layers of the Claude API are compaction (summarizing a long conversation), tool-result clearing (dropping old, re-fetchable tool output) and memory (notes kept in storage outside the context window). Every layer brings configuration that needs tuning and interactions that a developer has to understand. For that reason the Claude Cookbook on context engineering, published March 20, 2026, recommends beginning with the layer that fits the bottleneck actually being observed in the agent. Compaction uses the beta header `compact-2026-01-12`, clearing uses `context-management-2025-06-27`, and the memory tool needs no beta header.